**Scope of the checklist pattern in Agent Skills**

The checklist pattern, in which Claude copies a Skill's list of steps into its response and marks them done, applies to any complex, multistep process. Code is not a requirement, and analysis tasks qualify too. One example is a research synthesis workflow with five steps:

1. Read all source documents.
2. Identify key themes.
3. Cross-reference claims.
4. Create a structured summary.
5. Verify citations.

Should the citations prove incomplete at Step 5, the Agent Skill's instructions send Claude back to Step 3.